**Stalled subagents in Claude Code**

Subagents in Claude Code gained a time limit for stalls in version 2.1.113, released April 17, 2026. A subagent that stalled mid-stream began failing with a clear error after 10 minutes. Earlier, a subagent in that state hung silently. The 10-minute figure was stated for the mid-stream stall condition specifically.